**Numbers, please. What did Armanino get out of Claude?**

Anthropic's case study on the accounting firm Armanino gives three headline figures, presented as estimated time savings in audits. Time spent on manual writing tasks falls by 65%, and the follow-up clarifications needed drop by 60%. The third figure concerns delivery speed: 2 weeks from idea to production for new AI-powered tools. Armanino uses Claude on Amazon Bedrock, and the case study labels these benefits as estimates, so anyone citing them should describe them that way.